**How to connect AgentMail to Claude and send email from an agent inbox**

These steps use the AgentMail connector from the Claude marketplace, which gives AI agents their own email inboxes and is operated through tool calls.

1. **Get an AgentMail identity.** Sign up at console.agentmail.to. Signing up is free.

2. **Connect.** Choose "Add to Claude" on the marketplace listing. The connection uses OAuth with your AgentMail console identity, so you do not need an API key in Claude.

3. **Create an inbox.** The tool `create_inbox` makes a new agent inbox. Afterwards, `list_inboxes` lists the inboxes, `get_inbox` fetches one, `update_inbox` changes one and `delete_inbox` removes one.

4. **Send directly, or prepare a draft first.** To send a message, use `send_message`. To work through a draft instead, start with `create_draft`, read it back with `get_draft` and revise it with `update_draft`. The tool `send_draft` sends it, and the connector supports scheduling when a draft is sent. Use `list_drafts` to see existing drafts and `delete_draft` to discard one.

5. **Handle the mail that follows.** The tool `list_messages` lists messages. An answer goes out through `reply_to_message`, and `forward_message` passes an email along to someone else. The fifth message tool, `update_message`, updates a message.

The steps draw on three of the connector's tool groups: five tools for inboxes, five for messages and six for drafts.